**Q: I total my Claude eval spend from the results files only, since failed attempts produced nothing. Correct?**

A: That undercounts. Failed attempts can still carry billed usage, and it is part of what the loop has cost. For eval hill-climbing on a Claude-powered app (change it, re-run a fixed eval, repeat), recompute cumulative spend from the `results.jsonl` files and add the billed usage on any failed attempts logged in `errors.jsonl`. When cost is a guardrail for the loop, compare that combined total against the agreed budget ceiling every round, not just once at the finish.